An engineer maintaining an internal client library is adding validation for the pieces that can go into a content block's source. A colleague asks whether a whole document block could be placed there, alongside text and pictures.

In the Claude Messages API, the type in question is `ContentBlockSourceContent`, and it is a union of exactly two options:

```
ContentBlockSourceContent = TextBlockParam or ImageBlockParam
```

Each value is therefore either a `TextBlockParam` or an `ImageBlockParam`. `DocumentBlockParam` is not among them. It belongs to the broader `ContentBlockParam` union, which is defined as `TextBlockParam or ImageBlockParam or DocumentBlockParam or 13 more`. The validator should accept text and image block parameters for `ContentBlockSourceContent` and keep that narrower type separate from `ContentBlockParam`.